Ponds (shared lead pools in BoldTrail) and offices are covered by six tool names: `createPond`, `listPonds`, `getPondContacts`, `getNonPondContacts`, `listOffices` and `getOfficeMembers`. Property search alerts have four: `createSearchAlert`, `getSearchAlerts`, `deleteSearchAlert` and `goToSearchAlertsPage`. Another five listed names are `createTask`, `completeTask`, `getTasks`, `getAppointments` and `coach`. Each of these tools appears on the Claude marketplace listing for the BoldTrail plugin.